**Q: I've checked the allowed host, the proxy, my key file, and the SSH agent, and Git over SSH still won't work in Claude Code's Bash sandbox. What's left to try?**

First remove the `sandbox.filesystem.allowRead` entries you added for your SSH key and config, since they let any sandboxed command read the key. Then choose one of two fixes.

One is to switch the repository to an HTTPS remote, which you do in a terminal outside Claude Code.

The other is to run these Git commands unsandboxed by adding their patterns to `sandbox.excludedCommands`:

```json
["git fetch *", "git pull *", "git push *"]
```

Excluded Git commands can reach any host. Have Claude leave `cd` and `git -C` out of these commands, because either one can keep them sandboxed.